**Q: A coworker's Claude Sonnet 5.6 notes mention prefills and old beta headers. I'm coming from Claude Sonnet 4.6, so do those apply?**

They aren't on your checklist. Three steps are listed only for Claude Sonnet 4.5, Claude Sonnet 4, and Claude Haiku 4.5: replacing assistant prefills, checking how you parse tool input, and removing beta headers that Claude Sonnet 5.6 doesn't need, such as `context-1m-2025-08-07` and `interleaved-thinking-2025-05-14`. Replacing the `output_format` parameter is narrower still, and appears only for Claude Sonnet 4.5 and Claude Haiku 4.5. From Claude Sonnet 4.6, your Messages API request work includes thinking budgets, sampling parameters, and forced tool use, which all return errors on Claude Sonnet 5.6.